**Q: I run nightly tests and spend my mornings digging through the results. How does the MacCoss Lab get a morning report out of Claude Code?**

Claude Code generates a daily summary email each morning for Brendan MacLean, principal developer of the lab's protein analysis software Skyline. It shows test failures, exceptions and open support threads pulled from Skyline's nightly test infrastructure, and it lands in his inbox before he sits down to work. An MCP server, an integration that gives Claude access to real data, makes this possible. Claude wrote that server in Python. It draws from three separate relational data streams on a LabKey Server (a scientific data web portal), team email, and code with release tags on GitHub.